**What's actually in the Zoom plugin's five-minute preflight for Web Component View?**

Eight numbered parts. The first five are confirmations: the integration surface, the required credentials, the lifecycle order, event/state handling, and cleanup plus upgrade posture. Part six is a set of quick probes, short checks that init/auth, join/start and the media controls work. Part seven is a fast decision tree that maps three symptoms to their causes, and part eight lists source checkpoints, meaning links to Zoom's official docs and paths to raw docs in the repo. The runbook covers Zoom's Meeting SDK Web Component View, belongs to the Zoom plugin in Anthropic's `knowledge-work-plugins` repository, and is meant for use before deep debugging.